Real-estate listings are short, and so are the standards for them at one small brokerage: three sentences about tone and length. The developer wonders whether those few lines must be uploaded as a document before an agent can work toward them, or whether they can be skipped.

Skipping is not an option. In Claude Managed Agents (beta), the `user.define_outcome` event that sets a goal requires a `rubric`, the criteria for the result. Uploading is optional, though, because `rubric` takes either of two forms. Inline text uses `{type: "text", content}`, and a file reference uses `{type: "file", file_id}`. Three sentences fit well inline:

```json
{
  "type": "user.define_outcome",
  "description": "Write a listing for the two-bedroom flat on Elm Street",
  "rubric": {
    "type": "text",
    "content": "Under 120 words. Mention transit access. Avoid superlatives."
  }
}
```

A longer style guide kept as a file would use `"rubric": { "type": "file", "file_id": "file_01..." }`.